GitHub's auto-merge changes how Claude's PR Steward treats a pull request from a bot listed in `.claude/skills/steward/SKILL.md`. With auto-merge on, PR Steward by default doesn't start by itself, because GitHub could merge the fix before anyone reads it. A person with write access can start it there by commenting `@claude steward`. The fix can then merge before any person reads it, and the repository's branch rules decide whether it needs a review first.